**Our team's notes say Claude Desktop only polls Claude for Government every half hour. A colleague swears it's faster than that. Which of us is right?**

Each of you is describing a different range of app versions. Claude Desktop versions earlier than 1.46388.1 re-check Claude for Government for portal configuration changes about every 30 minutes, which matches your notes. Version 1.46388.1 and later re-check about every 10 minutes, which matches your colleague's claim. A current Claude for Government deployment calls for Claude Desktop 3.1623.4 or later, so devices that meet that requirement are on the 10-minute interval. The half-hour figure applies only to devices still running a build older than 1.46388.1. In both version ranges, the app also checks for changes at each launch.